Amira, a school administrator, doesn't want to watch her assistant reason through timetable conflicts. She wants the result when it's ready. Her vendor needs somewhere to hold finished work until it is sent.

Anthropic's guide "Building always-on agents" calls this the outbox. Most AI agents stream their response as it's generated, but always-on agents do most of their work in the background, so the user gets the outcome and a few details instead of every step.

The outbox is a separate table of outgoing messages, analogous to the event inbox that holds incoming events. A dispatcher, usually a background service analogous to the inbox's worker, reads the pending messages, decides what to deliver, and sends those to the user. When the agent defers a tool call to ask the user something, that request can either go through the outbox or be shown directly in the interface.